**Automating administration of a Claude Enterprise organization in PHP**

An IT administrator at a publishing house gets the same questions every week: who used Claude most, what each person cost, and which add-ons are installed for everyone. His internal dashboard is written in PHP, and he fills it in manually.

The Admin API, reached through the Anthropic PHP SDK, covers these questions from version 0.53.0 (2026-09-30). That release added to the Admin API:

- Claude Enterprise analytics, spend limits, and RBAC (role-based access control) groups and roles
- per-user usage and cost reports in analytics
- Plugins and Plugin Marketplaces

It also allowed removing a plugin's org-wide installation setting, and it marked the Organization API endpoints as generally available. Upgrading the dashboard to 0.53.0 or later lets him read usage and cost per user, and drop an org-wide installation setting that is no longer wanted.